Every Monday morning, a sales director named Ingrid would like a competitor summary to show up without anyone asking for it. Her team's analyst is the Chat SDK × Claude Managed Agents quickstart, which runs in a browser window through the web adapter of Vercel's Chat SDK. An adapter is the piece that connects the bot to one chat surface.

Proactive sends such as scheduled briefs have no path on web v1. The web adapter can only write during a request it is answering, so it has nowhere to deliver a message that no one requested.

For anything the bot initiates, the team needs one of the push-capable adapters: Slack, Telegram or WhatsApp. Moving the analyst to another surface means setting up that platform's app by following the adapter docs and swapping a few lines in `src/bot.ts`.